# Decision guide: which Claude Code connections get the HIPAA configuration

A Claude Enterprise organization can have a HIPAA configuration applied, either the unified one or the earlier one for local sessions. Whether a given Claude Code session picks it up depends on how that session signs in and where its requests go. These questions sort a developer's setup.

**Do requests go through a cloud provider or gateway?** Sessions that use Amazon Bedrock, Google Cloud's Agent Platform, Microsoft Foundry, Claude Platform on AWS, or a Claude apps gateway are not eligible. The same holds for an LLM gateway or any other custom `ANTHROPIC_BASE_URL`.

**Does the session use Claude Console credentials?** A Claude Console API key or federation credentials make the session ineligible. Such a session belongs to a Claude Console organization, and that organization has an agreement and settings of its own.

**Is the computer relying on a token or helper with no Enterprise sign-in?** `ANTHROPIC_AUTH_TOKEN` or `apiKeyHelper`, used on a computer with no Claude Enterprise sign-in, is not eligible.

**Is the developer signed in with a Claude Enterprise account, with Claude Code connecting directly to the Claude API?** This is the only eligible combination, and both parts are required.

An ineligible connection doesn't stop Claude Code from working. Developers can carry on using it, but the HIPAA configuration isn't applied to those sessions. The support article "Unified Claude Coverage for HIPAA customers" is the place to check whether the organization's Business Associate Agreement (BAA) covers a session on one of the ineligible connections.